Surveying firms upload drone imagery, and a sandboxed agent turns it into site reports at each firm's expense. An engineer dumped the bare credential string into a text file next to the agent's settings and wonders what shape the Anthropic SDK expects.

In a Linked billing sandbox (Claude Platform OAuth, beta), the firm's OAuth access token belongs in `credentials/customer.json`, a JSON object with three fields:

```json
{
  "type": "oauth_token",
  "access_token": "sk-ant-oat01-...",
  "expires_at": 1793635200
}
```

`type` is `"oauth_token"`, `access_token` carries the firm's token, and `expires_at` states when that token expires, in Unix seconds. It is a point in time, unlike the `expires_in` of a refresh response, which gives a lifetime in seconds.

Location matters as well. The `credentials` folder goes in the same configuration directory as the `configs` folder that holds the profile, side by side with it.